**New to the Anthropic Python SDK. After I hand back a tool result, how do I tell reasoning, tool calls and text apart?**

Match on `block.type`. This Claude Opus 5.6 request shows interleaved thinking, the reasoning between tool calls. The `messages` list holds the question, the assistant's `tool_use` block and a `tool_result` with the matching `tool_use_id`.

```python
import anthropic

client = anthropic.Anthropic()
tool_use_id = "toolu_01D7FLrfh4GYq7yT1ULFeyMV"

response = client.messages.create(
    model="claude-opus-5-6",
    max_tokens=16000,
    thinking={"type": "adaptive", "display": "summarized"},
    tools=[{
        "name": "get_record",
        "description": "Get a product or supplier record by ID.",
        "input_schema": {
            "type": "object",
            "properties": {"id": {"type": "string"}},
            "required": ["id"],
        },
    }],
    messages=[
        {"role": "user",
         "content": "Will product MUG-7 sell out before a reorder lands?"},
        {"role": "assistant", "content": [
            {"type": "tool_use", "id": tool_use_id,
             "name": "get_record", "input": {"id": "MUG-7"}}]},
        {"role": "user", "content": [
            {"type": "tool_result", "tool_use_id": tool_use_id,
             "content": "stock: 140, sales by week: 20, 35, 61, "
             "suppliers: SUP-2, SUP-5"}]},
    ],
)

for block in response.content:
    match block.type:
        case "thinking" if block.thinking:
            print(f"Thinking: {block.thinking}")
        case "tool_use":
            print(f"Tool call: {block.name}")
        case "text":
            print(block.text)
```

In a real loop, send each response back whole, including its thinking blocks, when you return the next result.